Between calls, a customer success manager finds messages from clients that have sat for half a day, some in English and some in Japanese. She wants answers prepared for her but still wants to press send herself. That matches the job of Henji ("reply"), an agent that Shahboz Ibragimov of Anthropic's Japan team described in October 2026 as part of the Nakama, his fleet on Claude Managed Agents.

Henji scans his inbox hourly for customer emails that need a response. For each, it prepares a draft reply in Japanese or English, depending on the thread. The content draws on the fleet's shared knowledge base, a memory store that every agent reads and writes, and the same one that Sabaki, his lead-triage agent, uses for first emails. Ibragimov can then review, edit and send the draft.